**Screening gift card orders**

Behind the "Buy" button of a digital gift card store, Claude reviews each order for signs of fraud. The buyer never sees a text box aimed at the model. The store's backend developer has to say whether this counts as promptable or non-promptable, the two classifications that Claude Platform applies to offerings according to what end customers can do.

A fraud check is a typical non-promptable offering. The end customer's action is to make a purchase, and what comes back is "Approved" or "declined." The reason covers both sides: limited instructions and limited output. The gift card store fits this pattern, since buyers only place an order and receive one of two results, so the developer classifies it as non-promptable. A fraud product that gives end customers more to do is classified by what they can actually do in it.